The `source` attribute on each item of the Anthropic Terraform provider's `anthropic_beta_plugin_marketplaces` data source says where that plugin marketplace's Plugins come from. It reads `manual` when they are uploaded. It reads `github`, `gitlab` or `public_git` when they are synchronized from the Git repository the owner connected, and nothing can be uploaded into such a marketplace. A value the API does not yet name is returned as stored.